In spring 2026, music teacher Owen had Claude build a rhythm quiz in a chat. Now he wants to hand it to a new class and save a copy of its code, and he wonders whether the old quiz still functions.

His quiz is a legacy artifact. Artifacts are pieces of work Claude opens beside a conversation, and legacy artifacts are those made in a chat before September 16, 2026. They keep working, and Owen can still publish and share his. The limit is that new legacy artifacts can't be made.

To get at the quiz's contents, Owen uses the controls at the top of the artifact panel. They let him view the code, copy the content, or download it. This differs from artifacts made from a template, such as Docs or Slides, which use the "Export" button.